A budget of 1,024 tokens is the smallest that a developer can set for manual extended thinking in the Claude Messages API, and tokens spent thinking are counted against `max_tokens`. That budget goes in `budget_tokens`, within a `thinking` configuration of type `"enabled"`. Developers who prefer to let Claude choose when to think and how much use `{"type": "adaptive"}` instead. Whether either type is accepted varies from model to model.

```json
{"type": "enabled", "budget_tokens": 2048}
```